An engineer at a logistics firm has prepared search and summary tools for each manual. She now needs one reasoning helper per manual, kept where she can find it by name, and she wants to watch what each helper does.

The Claude Cookbook recipe "Multi-document agents" (published March 2, 2024) builds these helpers as LlamaIndex ReAct agents in Python, which work in steps of thought, action and observation. Inside a loop over document titles, `query_engine_tools` holds that document's `vector_tool` and `summary_tool`, and `llm` is Claude Opus 5.5:

```python
from llama_index.core.agent import ReActAgent

agent = ReActAgent.from_tools(
    query_engine_tools,
    llm=llm,
    verbose=True,
)
agents[wiki_title] = agent
```

The dictionary starts as `agents = {}` before the loop and is keyed by title, so `agents["Toronto"]` is the Toronto agent. The recipe passes `verbose=True`, and its output shows Thought, Action and Observation lines.